A learner with 1.5 hr can take either Claude Code 101 (12 lessons) or Claude Platform 101 (13 lessons). With 2.5 hr, three more courses fit: Claude 101 (13 lessons), Introduction to Claude Cowork (14 lessons) and Introduction to Claude Tag (11 lessons). Whichever one is chosen, it comes with a single quiz and a completion badge. Together, these five courses make up the Claude Academy group called "Start your journey".